Keeping the API from fragmenting explains why an MCP elicitation form with pre-filled values needs no request of its own. Elicitation is how Model Context Protocol tools ask users for input on demand, and a form with defaults goes through the ordinary request, as in this TypeScript example:

```typescript
const response = await client.request("elicitation/create", {
  message: "Configure email reply",
  requestedSchema: {
    type: "object",
    properties: {
      cc: { type: "string", title: "CC", default: "john@company.com" }
    }
  }
});
```

A separate request type for such forms was the alternative that SEP-1034 (created 2025-07-22, Final) turned down. Later protocol changes are found in the current specification and its changelog.